**Q: How does the sample customer page for Zoom Cobrowse let both people draw while hiding certain form inputs from the agent?**

Both behaviors come from the settings object passed at initialization. The customer example in the zoom-cobrowse-sdk skill, from the partner-built Zoom plugin in `anthropics/knowledge-work-plugins`, turns on annotation for the agent and for the customer, and configures `piiMask` with a CSS selector and a mask type:

```javascript
const settings = {
  allowAgentAnnotation: true,
  allowCustomerAnnotation: true,
  piiMask: {
    maskCssSelectors: ".pii-mask",
    maskType: "custom_input"
  }
};
```

With those settings, the Zoom Cobrowse SDK masks sensitive inputs carrying the `pii-mask` class from the agent. The example applies the class like this:

```html
<label>SSN: <input type="text" class="pii-mask" placeholder="XXX-XX-XXXX"></label>
```